**A teammate's Claude OpenTelemetry destination form asks for URLs and headers, while mine asks for an API key. Why are we seeing different fields?**

You likely made different choices for **Provider**, the field of the Claude Console form that identifies the observability platform receiving your spans.

Selecting a platform that the Console lists brings up that platform's own details, such as an API key. Those details take the place of three fields: **OTLP endpoint URL**, **Request headers**, and **Traces endpoint URL**.

**Custom** is the choice for a platform that isn't in the list. With it, you enter the **OTLP endpoint URL** and **Request headers** yourself, and you can add a **Traces endpoint URL** if you need one, since that field is optional.